**Q: The Interactive Brokers page in the Claude marketplace uses AAPL in its sample trade. Should I read that as a stock pick?**

It isn't meant as one. The Interactive Brokers (IBKR) listing includes this disclaimer: "Any trading symbols displayed or discussed are for illustrative purposes only and are not intended to portray recommendations." AAPL appears in the sample prompt "Buy 100 shares of AAPL at a limit of $200", which shows how you might ask Claude to draft a trade instruction. The wording covers any symbol displayed or discussed, so it is not limited to that one example. Directly after the disclaimer, the listing also notes "Member SIPC."